PocketSmith Complete Access, the connector that gives Claude access to a user's PocketSmith personal finance data, is said by PocketSmith to go beyond the question "what did I spend?" Its Claude marketplace listing says it can uncover unusual merchant and timing patterns and show what spending reveals about the user's priorities. Among the example questions offered are "why does my cash flow dip next month?" and "what changed our net worth most this year?"